Over the years Yuki, a backend engineer, has collected shortcuts for her daily work: a short name for her test command and a small shell function that resets a local database. She has been pasting their definitions into her prompts so Claude can use them.

The pasting is unnecessary if they live in her shell startup file. Claude Code sources her shell's `~/.zshrc` or `~/.bashrc` in a non-interactive shell and captures the aliases, functions, and shell options defined there. Commands that Claude runs with the Bash tool then use what was captured.

This shell setup is one of the two things that can persist between Bash commands, the other being Claude's working directory. Separate commands don't share a shell process, so the startup file is the dependable home for Yuki's shortcuts.